# Connecting a Service That Wants Its API Key as the Username

Suppose a ticketing service at `tickets.example.com` authenticates with HTTP Basic authentication, taking its API key in the username position and no password. Claude should be able to call it through a Claude Tag Bundle. The Claude Tag API, in beta for Claude Enterprise organizations only, handles this with a `basic` credential.

The body for `POST /credentials` under the Bundle's URL looks like this:

```json
{
  "display_name": "Ticketing service",
  "allowed_hosts": ["tickets.example.com"],
  "auth": {
    "type": "basic",
    "username": "YOUR_SERVICE_API_KEY",
    "password": ""
  }
}
```

**Why `password` is present.** The field is required, yet an empty string is accepted. Send `""` and don't drop the field. Placing the key in `username` is fine, because the API treats `username` as secret just as it does `password`.

**Why the name is plain.** `display_name` is a required one-line label. A blank name is refused, and so is any name containing `sk-ant-`.

**What the omitted field means.** Three fields are required: `display_name`, `allowed_hosts` and `auth`. The fourth, `path_prefixes`, is an optional list of strings. Without it, all paths get the credential, so add it if only part of the service should receive the key.

**If a field is wrong.** A refusal of any one field leaves nothing stored. Correct the body and send it again.

**At request time.** When a request from Claude matches this credential, Claude Tag discards any `Authorization` header that Claude included and sends the stored username and password with Basic authentication.